In Anthropic's marketing plugin, the campaign-plan skill directs Claude to summarize the target audience in a brief audience profile, not a full persona. The profile is two sentences long and follows this template: "[Role] at [company type] who is struggling with [pain point] and looking for [desired outcome]. They typically discover solutions through [channels] and care most about [priorities]." Claude fills each bracketed slot with details about the audience being planned for.